Claude API prompt caching matches on the prefix, the leading portion of a request, and the comparison is exact to the byte. Changing any byte anywhere in the prefix invalidates everything that follows it. Three architectural measures address this. The system prompt is frozen, so its text does not differ between requests. Tools are listed in a deterministic order. Volatile content, meaning anything that varies per request, is placed with care. A `Date.now()` value or a UUID in the system prompt is a typical violation.